Of the five Claude models with fast mode, a faster inference configuration, four are marked available wherever they are listed: Claude Fable 5.2, Claude Mythos 5.2, Claude Opus 5.6 and Claude Opus 5.5. The fifth is marked research preview. It shows up only on the Claude API, under both Managed Agents and the Messages API, with no entry on the Google Cloud platforms or Microsoft Foundry. That fifth model is Claude Opus 5.